**Q: Which Anthropic-hosted tools can I call on the Claude API without adding a beta header? Exact type strings, please.**

Four server tools (tools that run on Anthropic's infrastructure) need no beta header:

- Web search: `web_search_20260318`, `web_search_20260209`, `web_search_20250305`
- Web fetch: `web_fetch_20260318`, `web_fetch_20260309`, `web_fetch_20260209`, `web_fetch_20250910`
- Code execution: `code_execution_20260521`, `code_execution_20260120`, `code_execution_20250825`
- Tool search: `tool_search_tool_regex_20251119`, `tool_search_tool_bm25_20251119`

Use one of these strings as the `type` of an entry in your request's `tools` array. The other two server tools, the advisor tool and the MCP connector, do need a beta header. Supported models vary by tool and by tool version, so confirm that your model works with the version you pick.